`find`, one of the browser tools in Anthropic's beta Messages API, locates page elements from a natural-language description. Its `query` string describes the element or elements wanted, for example "search bar" or "add to cart button", and an optional `tab_id` may accompany it. The result holds up to 20 matches, and it includes element references, which are identifiers that other browser actions accept as targets.

```json
{
  "name": "find",
  "toolset_name": "browser",
  "input": {"query": "add to cart button"}
}
```